**`MFG_DOWNTIME_COST_PER_HOUR` and the downtime rate order**

`MFG_DOWNTIME_COST_PER_HOUR` is the first place the Claude for Manufacturing plugin's `daily-production-report` skill looks for the hourly cost of downtime, and it is used if set. Next comes a confirmed rate in the plant profile, and after that a placeholder in the profile, labelled "placeholder rate — not confirmed". Whichever applies, the report names where the rate came from next to the priced downtime. If no rate is available, the skill prices scrap only and says plainly that downtime is unpriced.